**User-level connector permissions on Claude Team and Enterprise plans**

Connector access permissions on Claude Team and Enterprise plans are enforced at the user level. A connector links Claude to a third-party service, and an Owner or Primary Owner enables it for the organization. Even after that step, each user needs to authenticate with the third-party service when first using the connector. The exception is a connector that uses a shared credential.